**How do I get self-hosted Claude Managed Agents? I can't find a sign-up button anywhere.**

Access to self-hosted Claude Managed Agents, the option in which you deploy the Managed Agents server yourself with Docker Compose or Kubernetes, is granted on request. Contact your Anthropic account team to ask for it.

Before you do, check whether a Claude Console organization that you belong to already has access. In that case, sign in to the Claude Console at https://platform.claude.com and switch to that organization. If you had a self-hosted documentation page open that showed an access notice, reload it after switching.